**Q: `CodeExecutionTool20260521` or `CodeExecutionTool20260120`? Surely the later date just wins.**

Go by the feature you are building. The Claude API C# SDK has dated code execution tool classes, and the two you name are paired with different features. Agent Skills goes with `CodeExecutionTool20260521`, used together with `ContainerParams` and `SkillParams`. Programmatic tool calling goes with `CodeExecutionTool20260120`, alongside `ToolResultBlockParam` and `ContentBlockParam`.

The endpoint is the same in both cases. Agent Skills and programmatic tool calling are non-beta, which means requests go through `client.Messages.*` and use the request and response types in `Anthropic.Models.Messages`, with no move to `client.Beta.Messages.*`.